**Amazon Bedrock and Claude Platform on AWS**

Amazon Bedrock and Claude Platform on AWS are two separate ways to use Claude on AWS while keeping the account and billing already in place. On Amazon Bedrock, AWS is the operator, and the service sits inside the AWS security boundary. On Claude Platform on AWS, the operator is Anthropic, and the charges go through AWS Marketplace.